**Chain 3 of Claude for Manufacturing: members, metrics and cadence**

Claude for Manufacturing is a plugin in Anthropic's claude-plugins-official repository, published as a reference implementation that is not actively maintained. Its `morning-plant-pulse` skill builds the morning production report overnight and is the plugin's Chain 3, a sequence of skills run in order. The members are `data-consolidate`, then `daily-production-report`, and last the publish step that belongs to `morning-plant-pulse` itself.

Each stage has its reading. In step 1, Claude is told to load the `data-consolidate` skill file for the join and the eight mismatch classes when the engine cannot run. Step 2 calls for `daily-production-report`, which covers OEE (overall equipment effectiveness), the rankings and the reschedule scope boundary. Step 3 draws on three files: `shared/live-dashboard.md` for the dashboard, `shared/contracts/pulse-day-record.md` for the fields of the day record and the gap rule, and `reference/operations-dashboard.md` for the Today and Trend panels.

The chain is measured on OEE visibility and supervisor hours. Both metrics are owned by the middle member, `daily-production-report`. The skill credits the supervisor hours to the scheduled delivery, reasoning that the report already exists before anyone sets about building it by hand.

The overnight timing also explains how the skill treats maintenance data. A CMMS connector is a live link to the plant's maintenance system, and Limble is one such system. When Limble is not included or no CMMS connector is live, the skill rates the loss as negligible for this chain. An overnight batch suits an export cadence, and the maintenance rows come in the same scheduled drop as production and planning. One duty remains: the freshness banner on the dashboard must name maintenance as an export-sourced input, so that nobody assumes the figures are live.